**`claude plugin eval` and plugin permission hooks**

`claude plugin eval` is a Claude Code command that has its own deny rules. Claude Code 2.1.327 (November 17, 2026) changed it to keep those deny rules over a plugin's permission hook, so the hook did not override them. The same release had the command flag any calls that the plugin's hook let through.

```bash
claude plugin eval
```